A machine-learning engineer at a recipe app has rewritten his agent's prompt and wants to test whether the new version does better than the old one. He needs test data, tests, and a comparison, preferably without leaving his editor.

Raindrop's MCP server, listed in the Claude marketplace, gives a coding assistant tools for evals (evaluations of an AI application) and datasets:

```
create_dataset
add_dataset_rows
create_eval
create_eval_suite
compare_eval_runs
export_eval_labels
clear_eval_label
delete_eval
delete_eval_runs
```

The names map onto his job. `create_dataset` and `add_dataset_rows` concern the test data, `create_eval` and `create_eval_suite` the tests, and `compare_eval_runs` the comparison. Labels are handled by `export_eval_labels` and `clear_eval_label`, and cleanup by `delete_eval` and `delete_eval_runs`. He works with all nine through the coding assistant connected to his Raindrop org.